# Design note: rolling out Claude Code on a Claude Enterprise plan

**Scope.** Engineers will sign in to Claude Code with claude.ai accounts in an Enterprise organization. This note sorts the features we want by what each one needs before people can use it.

**Included on the plan.** Cloud scheduled tasks and Artifacts are part of Enterprise, as they are of Pro, Max, Ultra and Team.

**Dependent on the seat.** Cloud sessions are also offered on all five plans, but an Enterprise user needs a seat that includes Claude Code. Seat assignment therefore comes first in the rollout order.

**Dependent on the Owner.** Remote Control and computer use in the CLI are Owner-enabled on Enterprise, the same as on Team. Engineers who know them from a Pro, Max or Ultra subscription, where they are available outright, should expect to wait for the Owner's decision.

**Dependent on an admin.** Channels and Skills from MCP servers are Admin-enabled on Enterprise and Team: they remain off until an organization admin turns them on. Pro, Max and Ultra have no such gate. We track these requests apart from the Owner-enabled ones, since the two groups name different roles.

**Exclusive to Enterprise.** SCIM, the Compliance API and the Enterprise Analytics API are available to us because we are on Enterprise. Team, Ultra, Max and Pro offer none of the three, so anything built on them ties the organization to this plan.

**Limit on this note.** An Enterprise organization with the HIPAA configuration applied has some plan features turned off, and the lists above would need rechecking in that case.